**Q: My backend is Node.js. Which library and algorithm do I sign Zoom Video SDK tokens with, and what if I have no user ID to pass?**

The Node.js example in the Video SDK authorization reference of the partner-built Zoom plugin for Claude uses the `jsonwebtoken` package. It signs the JWT (JSON Web Token) payload with your SDK Secret using the `HS256` algorithm. The `user_identity` claim, a unique user identifier, is optional, and the example defaults it to an empty string when none is given.

```javascript
const jwt = require('jsonwebtoken');

function generateSignature(sdkKey, sdkSecret, topic, role, userIdentity) {
  const iat = Math.floor(Date.now() / 1000) - 7200; // 2 hours ago
  const exp = Math.floor(Date.now() / 1000) + 10;   // 10 seconds from now
  
  const payload = {
    app_key: sdkKey,
    tpc: topic,
    role_type: role,
    user_identity: userIdentity || '',
    iat: iat,
    exp: exp
  };
  
  return jwt.sign(payload, sdkSecret, { algorithm: 'HS256' });
}
```